Solara is a platform from Panorama, the K-12 education company that runs Claude in Amazon Bedrock. Anthropic's case study on Panorama describes it as "A purpose-built generative AI tool that processes student data while maintaining privacy compliance." It is listed first among the AI capabilities that Claude powers across Panorama's educational platform.